A product counsel has her screening tool recorded as a deployer's high-risk system and expects the register to print a checklist of duties. None appears, so she asks Claude what her obligations are.

The `/ai-inventory` skill in the ai-governance-legal plugin (anthropics/claude-for-legal) stores each system's role, its EU AI Act tier, and the basis for each. It deliberately contains no hardcoded role × tier → obligations table. When a user asks "what are my obligations for System X?", the skill tells Claude to do the analysis in conversation, tagged `[verify]`, and to route to `/ai-governance-legal:aia-generation` for the formal impact assessment if one is needed.

She therefore gets a discussion of her system's duties with verification tags, and can move to the impact assessment skill for a formal record.